Paying more in order to receive output tokens at a higher rate is a trade that Claude Platform makes available. A live coding assistant whose users watch long answers appear might accept premium pricing in return for up to 2.5 times as many output tokens each second. Only supported models offer this higher rate, and the feature that provides it is named fast mode.